**Am I right that the Compliance API integrations for Claude are aimed at IT and security teams on Enterprise and API accounts?**

Yes, on both counts. Anthropic's stated purpose for the Compliance API integrations is to "let IT and security teams govern Claude like the rest of their stack," meaning that Claude is connected to the security and compliance tools those teams already run. The Claude changelog entry that introduced the 28 integrations lists Claude as the product and gives two account types, Enterprise and API. Keep in mind that some of the integrations were in preview or coming soon at the time of that announcement.